**A colleague says everything in a Claude Managed Agents session is wiped after 30 days, chat included. Is that accurate?**

Your colleague has merged two different lifetimes. The conversation history of a session stays until you delete the session, so your deletion is what ends it.

The 30-day limit belongs to the sandbox, meaning the filesystem, installed packages, and files that the agent created. That state is preserved for only 30 days after the sandbox is created, and activity does not extend the window. A session that you resume later than that still has its conversation history, but it starts from a fresh sandbox. To continue such a session, send it a `user.message` event as usual. Managed Agents is in beta under the header `managed-agents-2026-04-01`.